# Decision guide: where to look for answers about MCP SEPs

SEPs are the numbered proposals of the Model Context Protocol (MCP). SEP-1850, "PR-Based SEP Workflow", arranged them as files in the specification repository, and that arrangement determines where each kind of answer is found.

| Question | Where to look |
| - | - |
| What does the protocol require today? | The current MCP specification and its changelog |
| How do I contribute a SEP? | `docs/community/sep-guidelines.mdx`, the contributor-facing instructions |
| What are the formatting, naming, sponsor and acceptance rules in brief? | `seps/README.md`, the concise reference |
| How did a SEP's text change over time? | Git history, since every SEP is in version control alongside the specification |
| What was said about a proposal? | Its pull request thread, where all discussion surfaces |
| What stage has a SEP reached? | The status in the file, used together with PR labels |
| Who is guiding it through review? | Its sponsor |

The sponsor is a Core Maintainer or Maintainer. This person reviews the proposal with constructive feedback, requests changes based on community input and ensures that quality standards are met before the SEP advances.

The two guide files are meant to agree: SEP-1850 requires that both reflect the workflow and be kept in sync.

One caution applies to SEP-1850 itself. This Process-type SEP, created 2025-11-20 and accepted 2025-11-28 by a Discord vote of 8 Yes, 0 No, 0 Absent, is Final. It records the design as accepted and leaves out later protocol changes, so it is not the authority on current requirements.